**Canto's agents in code review, UX, and QA**

Canto's Claude-based agents worked on code reviews, UX (user experience) tasks, and QA (quality assurance) tasks, CEO Wain Kellum reported in Anthropic's "Voice of the CEO" interview. Kellum said this work increased the company's velocity. He mentioned it together with the agents' handling of support tickets, as part of his account of how Canto, a digital asset management company founded in 1990, could tell its agentic operating model was working.